Removing `org:billing_attribution` on the **Permissions** tab is a one-way action. The tab belongs to your OAuth app in the Claude Console, and the scope is the deprecated billing scope of Linked billing, the Claude Platform beta that has customers pay for Claude usage through their own Claude organization. Apps created before `billing:attribution` existed can have it. After an app gives the scope up, there is no way to add it back to that app.